**A coworker says every modern C# file should declare its packages at the top with `#:package`. True for Claude code too?**

Not when the file is built through an existing `.csproj`. These two lines are syntax for .NET file-based apps:

```csharp
#!/usr/bin/env dotnet
#:package Anthropic@*
```

Placed in a `Program.cs` that a project file compiles, they stop your Anthropic SDK code from building, and the error is `CS1024: Preprocessor directive expected`. Leave both out. In a project created with `dotnet new console`, the command `dotnet add package Anthropic` supplies the package reference. `Program.cs` should then open with ordinary `using` statements such as `using Anthropic;`, followed by the top-level statements that call the Claude API.